A centralized multi-agent system, as Anthropic's guide "Building Effective AI Agents" defines it, uses a hierarchical pattern: one central supervisor delegates tasks to specialized agents, which creates clear chains of responsibility. Such systems are also called supervisory, orchestrator or router patterns. Each name stands for a slightly different permutation of centralized control, since some designs focus mainly on task delegation, others on routing decisions, and still others on full orchestration of agent interactions.